**Accepting a machine's new SSH host key inside Claude Desktop**

After a rebuild or reinstall, a remote machine presents a new host key, and Claude Desktop may offer a way to accept it in the app. Everything depends on one comparison: the fingerprint shown by Desktop against the fingerprint of the machine's own key. Without a match, choose **Cancel**, stay disconnected, and report the fingerprint you saw to the machine's manager if that is someone else. With a match, choose **Trust new key**, knowing that all keys saved for the host get replaced. The button that displays the fingerprint is **Review new key**.